About 1-3 minutes is how long the QuickDesign skill says a user has to read the plan while a Seedance video segment is being generated under Claude Code's auto mode. If the plan turns out wrong, the user interrupts by killing the background task. For that to work, Claude prints the complete plan summary ahead of the bash call and then launches the generation in that same turn without waiting for a reply. This is the non-blocking form of Gate 1, the skill's plan-summary gate, documented in anthropics/claude-plugins-community.